An estimator approved a model on Monday, and on Wednesday the customer sent a revised drawing. The account manager asks whether Monday's approval still stands. Under the Claude for Manufacturing plugin's rfq-to-quote skill, it does not extend that far. A yes at Gate 3, the stop where the estimator reviews the internal estimating model, covers only what was shown: that model, those tolerances as read, those datums and that operation list. A later drawing revision falls outside it. The yes has two other limits. It approves no hour, because hours are derived afterwards from what was confirmed, and it does not approve a cost-down idea. The account manager should treat the revised drawing, the hours and any cost-down suggestion as not covered by Monday's yes.